**Q: My understanding is that the disapprovals skill in the Google Merchant Center by Markifact plugin for Claude only lists individual products that were disapproved. Is that all it does?**

No, it covers more than that. The skill, named `google-merchant-center-disapprovals`, both finds and fixes Google Merchant Center disapprovals through Markifact. It is used for products that are disapproved and also for products that are limited. Beyond those, it handles item issues, account-level problems and the countries that each Google Merchant Center issue affects. So it is the skill to use for a problem with the account as well as for a problem with one item. The plugin's listing says that every change waits for your approval.